Any hard-coded value entered into a comparable company spreadsheet has to be accounted for in a cell comment, in one of two ways: by citing the exact data source, or by stating a clear assumption and explaining it. Where relevant, hyperlinks are added too, for instance to SEC EDGAR filings, Bloomberg pages or research reports. Claude verifies both points before delivery under the output checklist of comps-analysis, a skill in Anthropic's financial-services GitHub repository.